Claude Skills are built on naming three things, and the habit is worth keeping outside of skills too. Whenever a user hands Claude work that matters, they name the format, the tone, and an example of what good looks like. The practice applies whether or not a skill exists for the task.